Who attested to a security control in claude.ai, which control it was, when they did it, and whether an end date applies are all stored by Anthropic. So is the chosen value: Completed, Accepted risk, or Failed. For an automatic or information-only control, a snapshot of the control's value at attestation time is sometimes saved as well. Together, these items belong to the fields of a Security posture attestation, the part stored alongside the written comment.